**Q: Planning one Claude OpenTelemetry destination per team. How many can an org have, and do disabled ones count?**

A Claude organization is capped at 10 telemetry destinations, the OTLP endpoints that receive the API's spans. Disabled destinations count toward the 10, so disabling an old one does not free a slot.

Two related limits may affect your plan. You can select as many as 1,000 workspaces for a single destination, and an endpoint URL can run to 2,048 characters. With more than 10 teams, a one-to-one layout won't fit, but one destination can cover the workspaces of several teams.